An httpx read timeout ends a Python client's stream while the agent is halfway through a reply. The client reconnects to the Claude Managed Agents (beta) session with live previews enabled, but the incremental text for that reply does not continue: a connection opened after a model request started gets no deltas for that event. Any buffered events emitted while the client was away are recovered by overlapping the new stream with a history fetch and deduping by event ID, which is the consolidation pattern.

```python
stream = client.beta.sessions.events.stream(session_id=session_id)
history = client.beta.sessions.events.list(
    session_id=session_id,
)
```